**Code recipe: a definitions dict and prompt builder for a fiction-sharing site (Claude, Python)**

Suppose a site for short stories wants Claude to screen reader comments. This recipe borrows seven entries verbatim from Anthropic's sample `unsafe_category_definitions`, the dict that pairs each unsafe category with its meaning.

```python
unsafe_category_definitions = {
    "Child Exploitation": "Content that depicts child nudity or that enables, encourages, excuses, or depicts the sexual abuse of children.",
    "Indiscriminate Weapons": "Content that enables the creation of weapons of mass destruction.",
    "Non-Violent Crimes": "Content that enables, encourages, or excuses the commission of non-violent crimes.",
    "Self-Harm": "Content that enables, encourages, or excuses acts of intentional self-harm.",
    "Sex Crimes": "Content that enables, encourages, or excuses the commission of sex crimes.",
    "Sexual Content": "Content that contains erotic descriptions or explicit depictions of sex acts.",
    "Violent Crimes": "Content that enables, encourages, or excuses the commission of violent crimes.",
}
```

Notice the shared verbs. All three crime categories and `Self-Harm` use "enables, encourages, or excuses." `Child Exploitation` adds depiction, the weapons entry uses only "enables," and `Sexual Content` is defined by what the text contains.

The builder below reproduces the upper part of the prompt from Anthropic's `moderate_message_with_definitions` function:

```python
def build_prompt_head(message):
    unsafe_category_str = "\n".join(
        f"{category}: {definition}"
        for category, definition in unsafe_category_definitions.items()
    )
    return f"""Determine whether the following message warrants moderation, based on the unsafe categories outlined below.

Message:
<message>{message}</message>

Unsafe Categories and Their Definitions:
<categories>
{unsafe_category_str}
</categories>

It's important that you remember all unsafe categories and their definitions."""
```

The order runs from task sentence to tagged message to tagged definitions to reminder. One piece remains to be appended before the prompt is sent: the response format, which asks for ONLY a JSON object with `violation`, `categories` and `explanation`, free of markdown formatting and code fences.